Automatic archiving and automatic pausing of a scheduled deployment have different triggers in self-hosted Claude Managed Agents. The server archives the deployment when the deployment's agent is archived. It pauses the deployment when something else that it uses, such as an environment or a vault, is archived or missing. A blocked MCP server host also leads to a pause.